Filtering schema and table names in the Amazon Redshift Data API relies on the SQL `LIKE` wildcards `%` and `_`, written into `SchemaPattern` or `TablePattern`. Browsing the catalog of a database other than the one used for the connection is possible too, for cross-database queries. Anthropic's claude-tag-plugins redshift-api skill lists the field that enables this on `ListSchemas`, `ListTables` and `DescribeTable`, and its name is `ConnectedDatabase`.